Claude Tag can do more in Amplitude than read numbers: it can create and edit content while working with charts, dashboards, cohorts, and experiments. That ability comes from Amplitude's MCP tools at `https://mcp.amplitude.com/mcp`, a server for Amplitude's US data center only. What Claude can touch there is set by the roles and project access of a dedicated Amplitude user whose account is used to connect. In the **Add a connector** dialog, this option is named **Sign in to Amplitude as Claude**.